A Go client that reconnects to a Claude Managed Agents session may find, among the past events it lists, a tool call that paused for a decision and never received a confirmation or a result. That call still needs an answer, even though its ID is in the set used to skip duplicates. The client sends `OfUserToolConfirmation` through `client.Beta.Sessions.Events.Send`, with the paused event's ID as `ToolUseID` and an allow or deny `Result`. Such a paused call is one whose evaluated permission is `ask`.